The Print.com connector for Claude gives a user access to the catalogue tied to their Print.com account. Every product available to that account can be browsed, and the user can drill into a product's details, including the complete set of configuration options for each SKU (an individual catalogue item). The connector also offers ready-made presets, which serve as a starting point for a project.